**Q: Someone archived one of our incident channels, but the last message in it still says "active". I assume the On-Call Kit has Claude keep reporting it as open until a status line changes?**

That assumption is mistaken. The ONCALL.md policy template in Anthropic's On-Call Kit treats an archived or deleted incident channel or thread as resolved "regardless of what its frozen text says." The reason it gives is that nobody works an incident in a place that no longer exists.

This affects reporting only. The same policy says Claude never changes an incident's state (rule 2) and applies the lifecycle rules when deciding what to report. In your case the archived channel is read as resolved for reporting purposes, and Claude does not set a state on the record.